Sofia, a support engineer, finds two snippets in her team's wiki for the MCP Inspector. One manages sign-in with `--relogin`, and the other connects to a server from its Server Card URL. She adds them to her usual `--tui` command, but the TUI is not the client that owns them.

Both groups are CLI-only. The auth flags are `--use-stored-auth`, `--stored-auth-only`, `--relogin`, `--no-revoke`, `--wait-for-auth`, `--list-stored-auth`, `--print-handoff`, `--dpop` and `--oauth-debug`. The Server Card flags, used for connecting from a card, are `--server-card <url>` and `--card-var <key>=<value>`.

The `mcp-inspector` launcher forwards arguments to the web, CLI or TUI client, and each client defines its own flags. Sofia replaces `--tui` with `--cli` as the first argument. She cannot pass both, since more than one mode flag fails with `Specify at most one of --web, --cli, or --tui.`